`messages` in the Messages API request that delivers an async tool's final result holds the full earlier conversation. One example request, with `"model": "claude-opus-5-6"` and `"max_tokens": 16000`, has five messages:

1. `user`: the task.
2. `assistant`: the `run_tests` call.
3. `user`: the running result, marked `status: "running"`.
4. `assistant`: text and the `wait` call.
5. `user`: the wait answer and the final result.

The request declares the same `tools` as the one before it: `run_tests` and `{ "type": "wait_20261101", "name": "wait" }`. Async tools need Claude Opus 4.8 or a newer model.